**Error reference: rejected requests on a budgeted Claude Managed Agents session**

The entries below cover sessions that have a budget, a hard cap on list cost (consumption priced at public list rates).

**400 on a budget update: `budget.max_list_cost must be greater than the session's consumed list cost`**
The proposed cap is at or below what the session has already used. Caps can move in either direction: a session capped at $30.00 that has consumed $8.00 may be lowered to $12.00, but not to $8.00, since the comparison is strict. For a session that has paused, consumption usually lies slightly beyond the old cap, so compute the replacement from the reported `usage.list_cost` and not from the previous `max_list_cost`.

**400 on `user.message`, with a list of event types**
The session is at its cap, where events that start new work are refused. The list names the settle events, which resolve work in progress: `user.tool_confirmation`, `user.tool_result`, `user.custom_tool_result` and `user.interrupt`. None of them resumes the session; changing or removing the budget does.

**400 when creating a session with a budget**
One cause is a model that has no list price. Check the agent's model, the model of every agent on its roster, and the advisor's model. A single unpriced model makes the session impossible to budget.

**Budget change rejected on a session that was created successfully**
If the session's usage has come to include an unpriced model, the cap can no longer be changed. Removing the budget is the remaining way to resume, and removal is permanent.

**Not an error: `requires_action` while a thread is at `budget_reached`**
In a multiagent session, a waiting tool ask takes precedence over the cap in what the session reports. Answer it normally; the reply is a settle event and is not blocked.